**What does my MCP server need to report to get the Tools, Prompts, Resources and Logs tabs in the Inspector?**

Each of these four tabs in the MCP Inspector web client is tied to one capability that the server reports:

- `tools` brings up **Tools**, where you browse schemas, fill in arguments, call a tool and inspect its results.
- `prompts` brings up **Prompts**, for listing prompts, supplying arguments and previewing the generated messages.
- `resources` brings up **Resources**, for browsing, reading and subscribing to resources.
- `logging` brings up **Logs**, which shows the server's `notifications/message` output along with the log level control appropriate to the connection's protocol era (legacy or modern).

If one of these tabs is missing, check whether your server reports the matching capability.